An administrator who wants each new conversation and session to open on the configured defaults can set that in Claude Desktop on third-party (3P) with one key. The defaults are the first model in the `inferenceModels` list and the starting effort level given by `defaultModelEffort`, for example Claude Sonnet 5 at medium effort. To make all new work begin from that pair, add `"alwaysStartWithDefaultModel": true` at the top level of the configuration, outside the model entries.